`argocd.argoproj.io/hook-finalizer` is the finalizer to remove when an object stays behind after you remove an Argo CD install of a Claude Enterprise MCP tunnel. One way to remove it is `kubectl edit`. To see what remains of a removed Kubernetes install, run:

```bash
kubectl -n mcp-tunnel get pods,secrets
```

The list should show nothing from that install, apart from any renewal pods that stay on Argo CD.